**A launcher app sends a quoted true or false**

Priya tests software at a company whose internal app launches Claude Code for her. One morning Claude Code shows `Not a Boolean, but it can still turn off hooks and block command-sourced plugins`, and she starts searching her own files for the mistake.

The cause is in the launching app. This message, like `sent a non-Boolean disableAllHooks`, means that the app that started Claude Code sent the `disableAllHooks` value in the wrong form. A Boolean is a plain `true` or `false`, and a quoted `"true"` or `"false"` is not one. As the message warns, the malformed value can still turn off hooks and block command-sourced plugins.

Priya should ask the app's developer to send `disableAllHooks` as `true` or `false`, without quotes.